**Two ways to clear an extra usage limit**

Aisha coordinates courses at a training company, and Claude has just told her in Slack that it couldn't finish its turn because an extra usage limit was reached. She needs to decide whether to chase someone today or leave the task for later.

Claude Tag (Claude in Slack) has two extra usage messages. One starts "You've reached your individual extra usage limit" and appears in a one-to-one DM. The other starts "Your organization has reached its extra usage spend limit" and appears in a DM or a channel. Both clear in the same two ways:

* Ask a claude.ai organization owner to raise the limit in the claude.ai admin settings under **Usage**.
* Wait for it to reset when the next usage period starts.

Whichever Aisha chooses, she then mentions Claude in the same thread to retry.